**Q: Validating my Claude Code mod printed `gating hook without .catch: tool.call`. I've never heard the term. What's a gating hook?**

A gating hook is a hook in your mod that can refuse an action. Hooks are the event handlers that a mod passes to `on`, and `claude plugin validate` can print a `gating hook` line that names such a hook and reports whether it has a `.catch` handler. Your line breaks down into two pieces of information:

```text
gating hook without .catch: tool.call
```

The hook in question is the one on `tool.call`, the event that fires each time Claude is about to use a tool, and that hook has no `.catch` handler. Claude Code finds this by static analysis, without running your code. Mods need Claude Code v2.1.287 or later.